Inline comments may not show every finding from Claude's managed Code Review service, because GitHub can reject an inline comment. For a single view that includes those rejected ones, there is a table ordered by severity, giving each finding's Severity, File:Line and Issue. To reach it, open the pull request's **Checks** tab on GitHub and select **Claude Code Review**.